Up to 1.5 seconds normally, and up to 10 seconds under the non-interactive `claude -p`: that is how long the first subagent on a model will hold off so that Anthropic's settings for the model can arrive. Earlier it started without them. A related wait, for plugins to finish loading, applies to background subagents that restart and to turns that begin on their own. Claude Code introduced both in version 2.1.327.